Two decisions by the person get the same reply from your authorization server during sign-up from a connector in Claude (beta). They might refuse access on your permission screen. Or, after your sign-in request to `auth.claude.com` came back with `access_denied` and you displayed your login page, they might choose to cancel. Either way, you redirect the browser using the `redirect_uri` and `state` that Claude supplied in its own authorization request, and you include `error=access_denied`.